**SIGTERM in Claude Code's print/SDK mode**

SIGTERM, the signal that asks a process to terminate, is handled differently in Claude Code's print/SDK mode as of version 2.1.236. Before exiting, Claude Code no longer records an interrupted turn or synthetic tool denials. Two behaviors stayed the same: running commands are still terminated, and the process still exits with code 143.